**Claude account plan types**

A Claude account is on one of five plans: free, Pro, Max, Team, or Enterprise. Whichever of the five a person has, that account can exist alongside a Claude Console account, which is the account for accessing the Claude API, and both can be registered to the same email address. The plan account and the Console account stay independent in how they operate.